**Can I pull Enterprise Frontier Safeguards status for all my customers with one list request? My Ruby script gets `nil` for `programs.efs` everywhere, so I assume I'm missing a filter.**

The `nil` comes from listing itself. Listing user profiles in the Claude API returns `programs.efs` empty: `null` in JSON, `nil` in Ruby, `None` in Python and Rust, and `Optional.empty()` in Java. An empty value in a list response therefore says nothing about the customer's status.

A platform that offers Enterprise Frontier Safeguards (EFS) reads the status by retrieving each customer's user profile on its own:

```
GET /v1/user_profiles/{id}
```

The status is in `programs.efs` on that response, which the C# and Go SDKs name `Programs.Efs`. Plan on one retrieve call per customer whose status you need.